**Direct message routines in Claude Tag**

A routine (a standing job Claude runs on a schedule) that someone sets up in a one-to-one Slack direct message with Claude belongs to that person's account. When the person is removed from your Claude organization, Claude Tag turns those routines off. Channel routines behave the opposite way: they continue to run after their creator is removed from the organization, and remaining channel members can disable them.